`effort` is a field of the model config object in Managed Agents (beta), the object passed as `model` when creating an agent. It sets the effort level and accepts two shapes. One is a level string: `low`, `medium`, `high`, `xhigh`, or `max`. The other is an object of the form `{type: "<level>"}` holding one of those same levels.

```
{id: "claude-opus-5-6", effort: "high"}
{id: "claude-opus-5-6", effort: {type: "high"}}
```